Tomasz inherited a deployment script from a colleague who left the company. The script has an API key configured, but nothing in the repository says which of the firm's Anthropic organizations it belongs to, and the firm has one for its consulting arm and another for its product team.

He can ask the Claude API directly. Its beta Organization API has an endpoint named Get Current Organization:

```
GET /v1/organizations/me
```

The call retrieves information about the organization associated with the authenticated API key. The path contains no organization ID, only `me`, because the key used to authenticate the request determines which organization is described. Tomasz sends the request with the inherited key, and the organization it describes is the one the script has been working under.